**Q: My script builds image tags from the release number, so for the Claude Enterprise MCP tunnel it produced `v3.0.0` for everything. Why doesn't that match what was published?**

**A:** The release number is the Helm chart version, and the images can carry different versions. Release 3.0.0 (December 15, 2026) paired these:

| Component | Name | Version |
| --- | --- | --- |
| Helm chart | `tunnel` | `3.0.0` |
| Proxy image | `tunnel-gateway` | `v1.0.0` |
| Tunnel client image | `tunnel-client` | `v0.4.9` |

Only the chart had 3.0.0 as its version, and the two images didn't match each other either. Change the script so that it stores each component's published version and `sha256` digest per release instead of deriving them from the release number.